`mock.clock(on)`, from the `claude-code/testing` kit, answers a Claude Code mod's `$.clock` calls in a test. Without it, the mod's `$.clock.now()` fails with `no implementation for clock.now`. By contrast, `$.ui.invalidate`, `$.state`, and `$.session.append` work with no stub, the hook a test registers to answer in Claude Code's place. Note that a test can pass while hiding a `no implementation for` error, and every call failing that way needs its own stub.